A textbook passage may describe a shape or structure and assume the reader can see it. Pasting it into Claude with "Here's a passage I can't picture. Draw what it's describing so I can see it." supplies the missing picture. Concepts with moving parts, such as cycles and cascades, have a related problem because a still diagram freezes them at one frame, and asking to watch the process step by step gets an interactive version. Both results are inline visuals, which Claude offers in its desktop apps and on claude.ai web (all plans during beta, no mobile yet).